Priya runs backend engineering for a software platform that Anthropic has approved to read its lists of qualifying organizations. A colleague has handed her an ID beginning with `elst_`, and she wants to read what it refers to from her own service.

The Claude API's Get Eligibility List endpoint does this. It is a beta endpoint that reads one version of an eligibility list, meaning the organizations that Anthropic has determined meet the definition in one of its policies:

```
GET /v1/user_profiles/eligibility_lists/{eligibility_list_id}
```

Priya puts the version's ID in place of `{eligibility_list_id}`, and each call reads that single version. Access is restricted: only platforms that Anthropic has approved for this can call the endpoint. Priya's platform has that approval, so she can build on it. A developer whose platform lacks it cannot use the endpoint.